An IT administrator at a logistics firm has watched colleagues attach one skill after another to Claude in their Slack channels over several months. Her director asks a simple question in a meeting: does anyone know which of these actually get used? Until recently she had no ready answer.

On October 26, 2026, Anthropic's changelog announced a Skills view in Claude Tag analytics, labeled beta. The entry's headline reads "Claude Tag analytics show which skills get used," and the view reports how often Claude runs each skill attached in Slack channels. The administrator can bring that view to the next meeting, noting for her director that the feature was released as a beta.